**Too many confirmations from one dashboard**

Sofia plans shifts for a restaurant group in an interactive panel inside Claude Desktop on 3P. Each time the panel sends Claude a message, she has to confirm it.

The panel is an MCP App widget, which a connector returns in place of plain text. In Claude Desktop 20.12914.0 or later, the question shown when a widget messages Claude in a chat or a task also offers **Always allow**, as Code sessions do. Once Sofia picks it, Claude acts on that widget's messages without a click in every open chat, task, and Code session. An **Always allow** that she gave in a Code session before the update counts in chats and tasks too.

An administrator who wants to take the choice away sets `mcpPersistentAlwaysAllowEnabled` or `mcpWriteToolsAlwaysAllowEnabled` to `false`.